Elena, a project lead at a publishing house, wants one document telling her whether the team can begin on the old typesetting system and what to run next.

The code-modernization plugin's modernize-preflight command writes it to `analysis/$system/PREFLIGHT.md`, where `$system` is the system's name. The report leads with the Answers section, which holds the person's replies to five opening questions, and the Check 6 finding on whether the code is the whole system or a slice. Those come first because downstream commands, `brief` above all, read them.

A table follows, one row per check, with ✅, ⚠️ or ❌, what was found and the fix for anything not green. Each command then gets a Ready, Ready-with-gaps or Not ready verdict. The table is also printed in the session, ending with the single most important fix if anything is red and the next step:

```
/code-modernization:modernize-assess $system
```